To recover a Claude Code login that failed because a network filesystem ran out of space, free the space first and authenticate second. The cleanup has to happen on the filesystem that contains Claude Code's configuration directory, which is `~/.claude` or whatever directory `CLAUDE_CONFIG_DIR` points to; removing unneeded files there gives Claude Code room to save the login. Then sign in once more, by typing `/login` at the Claude Code prompt or by running `claude auth login` in your shell.